**What counts as reading a tolerance in claude-for-manufacturing**

Applying a drawing's general-note tolerance to a feature counts as reading under the claude-for-manufacturing geometry estimate contract, and the row must cite the note it came from; anything else is not treated as a tolerance. Each feature row declares how it was read using four words shared with the intake form, the handoff emitted by `customer-inquiry-intake`: `printed_callout`, `general_note`, `from_text` or `unreadable_flagged`. The required enum field that takes one of them is `reading_basis`.